Close to 23,000 healthcare facilities in sub-Saharan Africa share one problem: health data that differs by facility and can change at any moment. That scale made acting on data "insurmountable until AI was an opportunity," which is why the problem seemed suited to AI. Both the figure and the judgment come from Kristy Crabtree of the International Rescue Committee, speaking in Anthropic's Q&A about the organization's Burkina Faso pilot with Claude.